**What belongs in a search result's `title`**

`title` is a required field on the Claude API's `search_result` block, the block that passes your content to Claude for citation. Each citation returns the title you supplied alongside the source. A good value is descriptive, accurately reflects the content of that result, and follows the same formatting as the titles of your other results.

```json
{
  "type": "search_result",
  "source": "https://docs.company.com/overview",
  "title": "Product Overview",
  "content": [{ "type": "text", "text": "Acme Dashboard is a monitoring tool for distributed systems." }],
  "citations": { "enabled": true }
}
```